The developer of a contract-drafting tool on Claude Opus 5.5 wants to try Claude Fable 5.2 and fears rewriting the request layer and every tool handler.

That rewrite is unnecessary, because Claude Fable 5.2 uses the same Messages API and tool use patterns as Claude Opus 5.5. In Python, the model ID changes like this:

```python
model = "claude-opus-5-5"  # Before
model = "claude-fable-5-2"  # After
```

Two behaviors also match. Both models always think adaptively, meaning the model determines when and how much to think. Both return a 400 error for forced tool choice. Those parts of the drafting tool's requests therefore carry over as they are.

Other things do differ and need review before traffic moves, including data retention, prefix checks, safety classifiers, pricing and the default effort level.